The automated safety monitoring systems that Anthropic operates look for misuse in prompts and responses. Their scope on Claude Platform is any workspace with Anthropic-managed storage or Enterprise Frontier Safeguards, while workspaces on Legacy Zero Data Retention (ZDR) are excluded. Because the check is fully automated, nobody sees the content at this step. It also produces no `anthropic_access` event, the event that records a person at Anthropic viewing data.